A wedding-toast ghostwriter running on Claude is graded by a second model for warmth. The developer dumps the grader's reasoning and the response time into a single notes string per attempt, and neither is easy to find afterward.

The hillclimb state schema v2, the format of the `state.json` that an adapter hands to the `report.html` renderer, separates the two on each `RepResult` (one attempt by one variant on one case). The judge's reasoning belongs in `explanation`, keyed by metric id with a string value. Runtime numbers belong in `perf`, keyed by perf field id with a numeric value.

```json
{
  "scores": { "warmth": 6 },
  "explanation": { "warmth": "Kind, but never names the couple." },
  "perf": { "latency_s": 5.1, "out_tokens": 410 }
}
```

Both `latency_s` and `out_tokens` are in the default perf set used when `perf_fields` is absent.